The "your own certificates" feature lets you create the certificate authority (CA) and, optionally, the proxy's server certificate for an MCP tunnel in Claude Enterprise. Its availability is identical to the availability of MCP tunnels. Whatever availability applies to MCP tunnels also applies when you bring your own CA or your own server certificate.